A first Claude API script often holds two hand-typed strings, the key and the model ID, and each can fail in its own way. The key should move out of the script and into an environment variable, since a key embedded in code can leak, and the outcome is a 401. The model ID has to be spelled exactly, as in `claude-opus-5-6`. Misspelling it leads to a different status code, a 404.